Reading through a subagent's long transcript in Claude Code, a platform engineer named Yuki tries to work out which files it checked before it reached its conclusion. Skimming hundreds of lines is slow.

She can ask with `/btw`, the side-question command, while that transcript is open:

```
/btw which files did this subagent check?
```

In Claude Code v2.1.314 or later, Claude answers from the open subagent transcript instead of the main conversation, so she can ask what the subagent did. A later `/btw` from that transcript sees only the side questions she asked from it, not those asked elsewhere.

Agent teams are an exception. When the open transcript belongs to an agent team teammate, Claude answers `/btw` from the main conversation, not from the teammate's transcript.